**Questions and Answers About fal Agent**

**What problem is fal Agent meant to solve?**
fal Agent is the Claude-powered creative agent on fal's generative media platform. fal presents it as a way for teams to get from a brief, the written description of a creative job, to finished content. The agent orchestrates workflows with several steps, producing assets and then editing and refining them, all directed in natural language.

**Who picks the model for each task?**
In fal's description, the user explains the creative goal and lets fal Agent choose the models. The agent also coordinates the generation and iterates on what comes back.

**Can it work on media we already have, or only make new things?**
It can transform existing media. fal names relighting, camera control, object removal and style transfer as examples of the edits available, and indicates that there are more.

**How do we keep a consistent look from one project to the next?**
fal Agent supports organizing and reusing assets. Users can reference images, videos and other items already in their library, which fal offers as the way to maintain consistency across projects.

**Where do we buy it, and can existing spending commitments count?**
fal is sold through the Claude Marketplace. If an organization already holds an Anthropic commitment, it can apply that commitment to fal there. Organizations can contact the team through the listing to work out the right purchasing path.